**Reading a 403 from a federation rule update**

After an HTTP 403 response to a request that modifies a workload identity federation rule in the Claude API, look inside the response body at `error.details.error_code`. General HTTP errors are possible on this call as on any other method, but Update Federation Rule also has one specific code tied to status 403. That code is `sandbox_egress_restricted`.